**What is the third argument when canceling?**

*Writing a cleanup function in Go that stops a Claude message batch. A context and an ID seem like all it could need, but my editor says a third value is expected. I've got no options to pass. What goes there?*

Pass an empty `anthropic.MessageBatchCancelParams{}`. In the Claude Go SDK, the Message Batches methods take a params struct after the batch ID even when that struct is empty, so the context and the ID alone are not enough:

```go
canceled, err := client.Messages.Batches.Cancel(ctx, batch.ID, anthropic.MessageBatchCancelParams{})
if err != nil {
    log.Fatal(err)
}
fmt.Println(canceled.ProcessingStatus)
```

The neighboring calls have the same shape. Polling with `Get` ends in `anthropic.MessageBatchGetParams{}`, and fetching results with `ResultsStreaming` ends in `anthropic.MessageBatchResultsParams{}`.